**A software migration that runs for hours**

A software migration lasting hours is the example Anthropic uses for the most ambitious, open-ended kind of technical work. In its claude.com changelog, Anthropic names the model that it says handles such tasks: Claude Fable 5.2, whose model ID is `claude-fable-5-2`. The same entry frames the model as the choice for a user's hardest, longest-running technical work.